**Q: Our plan for Claude API fast mode: on a 429, retry at standard speed. Anything wrong with that fallback?**

Possibly, so verify two things in the current fast mode documentation first. One is how fast mode, set with the request's `speed` field, is rate-limited. The other is whether fast and standard speed share cached prompt prefixes. If they don't share them, your retry at standard speed after a 429 rate-limit response also lands on a cold cache. The request then loses the faster output and has to process its prefix uncached, which adds to time to first token. Plan for 429s in your design, and account for that slower fallback path when estimating what fast mode gains you.